A never-finishing risk detection check on a self-hosted Claude Managed Agents server has one remedy, which is to wait. If the server crashes during a check, that check blocks new ones and clears 20 hours after it started. Turning risk detection off and on doesn't clear it. During the wait, the server log can show `waits for an open run`.